**I'm going through old session history, and some tool events have an outcome but no `evaluation` object. How do I work out which policy applied?**

Infer it from the outcome. Claude Managed Agents (beta) tool use events recorded before the `evaluation` field was introduced don't include that object, which on newer events names the permission policy behind the result. For those older events, use `evaluated_permission`:

- `"allow"` should be read as `always_allow`, the policy that runs calls without a check.
- `"ask"` should be read as `always_ask`, the policy that holds each call for approval.

Age isn't the only reason for a missing `evaluation`. A call to a tool that isn't enabled in the session also lacks it, and that event carries `"deny"`.